**Q: We let servers connect out to `160.79.104.0/23` for the Claude API. Anthropic's requests to us use `160.79.104.0/21`, which overlaps, so part of that direction is open already, correct?**

It isn't. The overlap is intended: Anthropic's inbound range `160.79.104.0/23` is part of its outbound range `160.79.104.0/21`. A firewall rule for one direction still doesn't cover the other. Your outgoing rule doesn't admit requests that Anthropic sends to you, such as tool calls to an MCP server, and an incoming rule for the `/21` wouldn't let you connect out to the `/23`.

If you restrict both directions, write both sets of rules. Allow outgoing connections to `160.79.104.0/23`, `153.61.224.0/22` and `2607:6bc0::/48`. Allow incoming connections from `160.79.104.0/21` and `153.61.208.0/20`, with further access control, since all Anthropic customers share those.